**The `wait` action**

`wait` inserts a pause before the next action in Claude API computer use. It is one of the member tools (individual actions) of `computer_toolset_20260801`, and its one input, `duration`, is a number of seconds that can go up to 300. A typical moment for it is while an application is still loading.

```json
{ "type": "tool_use", "id": "toolu_...", "name": "wait", "toolset_name": "computer", "input": { "duration": 5 } }
```